Timestamps and queue positions change with every request, and on the Claude API they should never come before the stable prefix, the part of the prompt that stays identical between calls. Placed there, they make each request a full prompt cache write. Anthropic tested this with a status line of 25 tokens. At the front of the system prompt it forced every request to write the entire conversation; relocated to the end of the newest user turn, it did not disturb the cache read.